**Q: What do I gain by requesting Zoom's `workspace:read:admin` instead of `workspace:read`?**

Eight additional APIs. `workspace:read:admin`, described as "View workspace reservation information for the account", covers 14 APIs in the classic OAuth scopes reference of the partner-built Zoom plugin for Claude (anthropics/knowledge-work-plugins repository). These eight are not listed under `workspace:read`:

- Get a user's workspace's reservations
- Get Workspace Calendar Free/Busy Event
- Get a workspace
- Get a workspace QR code
- Get a workspace asset
- Get all workspace assets
- List released workspaces by timeout
- List workspace reservation questionnaires

The remaining six APIs appear under both scopes. One `workspace:read` API, Get a workspace location floor map, is not on the admin list.